Claude Managed Agents, Anthropic's suite of APIs for cloud-hosted agents, offers a feature called multi-agent coordination. With it, an agent can spin up other agents and direct them, so that complex work is parallelized. In the April 8, 2026 announcement, Anthropic listed multi-agent coordination as available in research preview, with access granted by request, while Managed Agents as a whole launched in public beta.